**Checking that a transcript store behaves as the SDK expects**

After copying a reference adapter or writing a new one, a TypeScript developer needs evidence that it meets the behavioral contracts of the Claude Agent SDK's `SessionStore` protocol. There are 14 such contracts, and a ready-made harness checks them in whichever runner supplies its `test` function: Jest, Vitest, node:test or bun:test. That harness is the conformance suite, `shared/conformance.ts` under `examples/session-stores/`, which all three reference adapters (S3, Redis, Postgres) pass. A passing run shows correct behavior but says nothing about resilience, which calls for a separate load test at expected throughput.